Two tickets wait on the board of a furniture-assembly help app: move to a newer model, and revisit how hard Claude works on each answer. The developer planned them for separate days.

One prompt to the `claude-api` skill in Claude Code covers both:

```text
/claude-api migrate this code base to the latest Claude Opus model and re-tune effort
```

The `migrate` subcommand swaps model IDs and handles breaking parameter changes. Its effort calibration recommends an `output_config.effort` starting point for the target model, for example the default `high` on Claude Opus 5, or `xhigh` for coding and agentic use cases on Claude Opus 4.8 and Claude Opus 4.7.

If the scope is unclear, the skill asks before editing. It explains each change as it goes and ends with a checklist to verify yourself, typically integration tests, prompts that control length, and new cost and rate limit baselines.